Cyera Agent Guardian, the control layer that Cyera offers for Claude environments, runs against an organization's own repositories, prompts and workstations. The stated result, according to Cyera's listing on the Claude Marketplace, is that protection is grounded in the data and access that belong to that particular organization.